Task budgets, which give Claude an advisory token allowance for an agentic loop, are offered in beta through the Messages API on the Claude API, Claude Platform on AWS, Claude Models on Google Cloud (Anthropic managed and Google managed), and Microsoft Foundry (hosted on Anthropic and hosted on Azure). The supported models differ by platform. Claude Opus 5.6, for example, is listed for task budgets on the Claude API but not on Microsoft Foundry (hosted on Azure).